After moving his novel-editing assistant from one Claude model to another, a developer sees input token counts on later turns change, although the manuscripts are the same. The assistant lets Claude reason before every reply.

One thing to check is how each model treats thinking blocks, the parts of a Claude API response that hold Claude's reasoning. Which earlier thinking blocks are kept in the context depends on the model. A kept block is billed as input tokens at the length of the full thinking, and a block that the API strips or drops costs nothing.

As an example, if Claude Opus 5.5 thinks for 3,000 tokens, those 3,000 tokens come back as input on the next turn, with the prompt and the answer. Prompt caching bills earlier turns, thinking included, at the cache read rate. Thinking settings should stay the same so that the cache keeps matching.